A food truck operator receives a tax form from the company that processes her card sales. She has been gathering paperwork on a freelance menu designer and asks whether the form belongs in that pile.

It belongs with her own income. The tax-season-organizer skill, included in Anthropic's Small Business plugin, notes that Square, like PayPal and Stripe, issues a 1099-K to the business for card receipts above the threshold. That 1099-K is the business's own income reporting, not a contractor's, so it says nothing about what she paid the designer.

The skill still has Claude mention it. Claude notes the Square 1099-K for the accountant so that gross receipts on the tax return reconcile to the processors. The skill deals with US federal tax, and the plugin advises that outputs be reviewed by the owner and, where appropriate, a qualified professional.